**PointOne and Its Connector for Claude**

PointOne is an AI-powered timekeeping and billing-compliance platform, and its customers are law firms. It appears in the Claude marketplace with the tagline "Timekeeping and firm intelligence." The marketplace listing describes a connector, meaning an integration that lets Claude work inside the PointOne workspace of the person who is signed in.

Much of what the connector offers is retrieval. According to the listing, Claude can locate clients and matters, go through billing guidelines and classification codes, and produce summaries of time. It can also check compliance findings that already exist and view the timers that are currently active.

A second group of abilities changes records. Users can create time entries of their own, update them, and archive them. They can start a timer and stop it. Entries can also be submitted for billing, under two conditions: the entry has to be eligible, and the submission happens after confirmation.

Both groups operate inside the same boundaries. The listing names four controls that apply to every action: the user's permissions, the firm's settings, ownership restrictions, and ethical walls. An ethical wall is a barrier inside a firm that screens particular people from particular clients or matters. Reading a billing guideline, editing an entry, and stopping a timer through Claude all remain subject to these four controls.